**Q: Sorry if this is basic, but I've got a pile of finished sessions from testing. In the Anthropic TypeScript SDK, can I delete them, or is archiving the only option?**

Sessions support both, through two beta methods on `client.beta.sessions`:

```ts
client.beta.sessions.delete(sessionID, { ...params })
client.beta.sessions.archive(sessionID, { ...params })
```

Deleting calls DELETE /v1/sessions/{session_id} and returns a `BetaManagedAgentsDeletedSession`. Archiving calls POST /v1/sessions/{session_id}/archive and returns a `BetaManagedAgentsSession`, which is also the type that `create`, `retrieve` and `update` return for a session. In both calls the session's ID, `sessionID`, is the first argument and a params object is the second. The word "Deleted" in the type name marks the result of `delete`.